**How to add Sign in with Claude to a product's login page**

These steps outline putting Sign in with Claude, a beta feature of Claude Platform, on an app or website so that Claude users can log in with their Claude account.

1. **Confirm the prerequisite.** You must have a Claude Console organization on the first-party Claude API (`api.anthropic.com`).
2. **Register an OAuth app.** Registration gives you a client ID. If you also run a connector in Claude, it uses this same app, so you register only one.
3. **Place a Claude sign-in button on the login page.**
4. **Handle each click.** Send the user to Claude, exchange the code that comes back for an ID token (the signed token carrying the user's approved details), and then look up the matching account or create one.
5. **Decide whether you need offline access.** Request it if you will want fresh ID tokens after the sign-in, for instance to verify that the user's access is still in place. A sign-in that includes offline access produces a sign-in connection, and both you and the user are able to end it.
6. **Try the flow with test users.** Every new app begins in testing, and during that stage only its test users can sign in.
7. **Publish.** Opening the app to other people takes two things: you publish it, and Anthropic reviews it.

Because the feature is in beta, the endpoints and parameters behind these steps can change.